**I've found the volume for a session that I care about in our Docker Compose install of self-hosted Claude Managed Agents. What's the way to save its files before finishing a database restore?**

Archive the volume to a `.tar` file. Each `/workspace` volume is named `<project>-ws-<session-id>`, so take both variable values from that name:

```bash
project=<project>
session=<session-id>
docker volume inspect "$project-ws-$session" >/dev/null &&
docker run --rm --pull never --user 0 --entrypoint tar \
  --mount "type=volume,source=$project-ws-$session,target=/workspace,readonly" \
  "$project-sandbox" -C /workspace -cf - . > "workspace-$session.tar"
```

The `docker volume inspect` call confirms that the volume exists, and the copy runs only if it succeeds. The `$project-sandbox` image then runs `tar` with the volume mounted read-only, and the output lands in `workspace-$session.tar`.